Once a Rust program has a user message that points at a Files API upload, what remains is to send it and read the reply. Sending goes through the Messages API. The Anthropic Rust SDK first packs the model name `claude-opus-5-6`, the message array and the value `16000` into request parameters with `MessageCreateParams::new`. Those parameters are passed to `client.messages().create(params).await?`, and Claude's reply text comes from calling `.text()` on the response.

```rust
let question = MessageParam::user([
    DocumentBlockParam::from_file_id(&file.id).into(),
    ContentBlockParam::text("Summarize this report."),
]);
let params = MessageCreateParams::new("claude-opus-5-6", [question], 16000);
println!("{}", client.messages().create(params).await?.text());
```